**Q: I've done plenty of front-end work and want to match the Claude for Manufacturing typography. When does each of its three fonts get used?**

The plugin's artifact style guide gives each font one job. The display font, `--font-display`, is for page titles and section headers only, at weight 600. The body font, `--font-body`, covers everything read as prose. The monospace font, `--font-mono`, is for every number that sits in a column: counts, quantities, minutes, currency, part numbers, work order numbers and dates in a table. Mono is to be paired with this declaration:

```css
font-variant-numeric: tabular-nums
```